To have Claude join in again without being mentioned in a Slack group DM, send a request such as `@Claude go back to replying here without a mention.` A fresh card appears, and you select **Confirm** on it. Until then, a mention still gets an answer, and Claude still reads replies in threads that began with an `@Claude` mention. The request undoes Claude Tag's mention-only setting for that group DM.